**Does MCP require my client to have a log panel or console for server log messages?**

No. The Model Context Protocol (MCP) specification, version `2026-07-28`, does not mandate any user interaction model for logging. An implementation is free to expose logging through whatever interface pattern suits its needs. Showing log messages in the UI is something a client MAY do, as are filtering or searching them, displaying severity visually and persisting them, but none of these is an obligation. Keep in mind that MCP Logging is deprecated as of that same protocol version, and new implementations SHOULD NOT adopt it.